Future agent sessions can draw on past ones through a wiki-style memory store that they mount read-only. One Claude Managed Agents cookbook creates such a store by exporting an agent's completed sessions as transcripts, passing them to a dynamic workflow that distills them, and scheduling the job nightly with cron. It calls this a small working "dream," and the notebook is `CMA_dreaming_with_a_dynamic_workflow.ipynb`.